`api_key_created` (the `APIKeyCreated` object) is a compliance activity type that the Claude API logs when a new API key is created. Records of this type can be listed by filtering on it:

```
GET /v1/compliance/activities?activity_types[]=api_key_created
```

Each record includes `api_key_id`, the tagged ID of the created key. The optional `scopes` array of strings lists the key's scopes. The optional `restricted_to_organization` boolean, which may be null, says whether the key was restricted to the creating organization rather than granted access across the whole parent organization.